Tomasz runs a small data-tools team and wants Claude's commits and comments to come from an identity limited to contents, issues and pull requests. He registered his own app on GitHub and now has a downloaded key file and an ID number.

With a cloud provider such as Amazon Bedrock, the Claude Code GitHub Action can authenticate to GitHub through a custom GitHub App. Tomasz adds two repository secrets: `APP_ID` holds the app's ID, and `APP_PRIVATE_KEY` holds the contents of the `.pem` private key file. A token step with `id: app-token` takes them as `app-id` and `private-key`, and the Claude step receives the resulting token as `github_token`:

```yaml
- name: Generate GitHub App token
  id: app-token
  uses: actions/create-github-app-token@v2
  with:
    app-id: ${{ secrets.APP_ID }}
    private-key: ${{ secrets.APP_PRIVATE_KEY }}

- uses: anthropics/claude-code-action@v1
  with:
    github_token: ${{ steps.app-token.outputs.token }}
    use_bedrock: "true"
```

The Bedrock credentials step goes between these two steps.